A dependency-update agent is pushing to the wrong branches and calling an internal package service. The engineer freezes it and wants to know how long network activity can linger.

On a self-hosted Claude Managed Agents server, each channel has its own window after a pause:

* Git transfers through the server end within about 10 seconds.
* The egress gateway can keep sending credentials for 1 minute.
* The gateway can keep connections for 2 minutes.

So a push in progress may still land, and calls to the package service may continue briefly with credentials attached. If those windows are too long, stopping the sandbox ends both the Git transfers and the gateway traffic sooner. The engineer should also stop any suspect sandbox before unpausing, because one that still runs can regain Git and gateway access.